**Major: Claude Marketplace listing**

Major is a partner product listed on the Claude Marketplace at claude.com, where it appears under the label "Enterprise App Building | Powered by Claude". The listing summarizes the product in one line: "Build dashboards, automate workflows, and run agents on your company's data, governed by IT." That line names three activities (dashboards, workflow automation and agents) and places all of them under the governance of the company's IT department.